**Q: What does the MakeBox for Pinterest plugin actually connect to?**

It connects to `pin.makebox.ai`. The MakeBox for Pinterest plugin, which is listed in the Claude marketplace for creating, publishing and scheduling Pinterest Pins from Claude, includes a connector called Makebox Pinterest, and the address given for that connection is `pin.makebox.ai`. The capitalization differs between the two names: the plugin is written "MakeBox for Pinterest," while the connector appears as "Makebox Pinterest," with a lowercase b and without the word "for."